# Code review: a launch script that makes Claude Code wait for subagents

**Goal of the change:** let Claude wait for the `reviewer` subagent's report in interactive terminal sessions, while keeping background work available for everything else.

```bash
export CLAUDE_CODE_DISABLE_BACKGROUND_TASKS=1
claude
```

**Review: changes requested.**

This variable does make Claude wait. With `CLAUDE_CODE_DISABLE_BACKGROUND_TASKS` set to `1`, Claude Code lets subagents finish before continuing. It does more than the stated goal, though. Background commands are turned off along with it, and **Ctrl+B** stops moving anything to the background, so nobody can step out of a long wait that way.

The narrower fix is to turn off fork mode, which is on by default in interactive sessions. Remove the export and put this in `settings.json`:

```json
{
  "env": {
    "CLAUDE_CODE_FORK_SUBAGENT": "0"
  }
}
```

Please add these notes for the team:

- After making the change, run `claude` again from the shell. VS Code users should open a new conversation.
- With fork mode off, request the wait in the prompt when a result is needed first, for example "run the reviewer subagent and wait for its report".
- During a wait, **Ctrl+B** in the terminal lets you resume working. The VS Code equivalent is the **Run in background** control.

The original script is the right choice only if the team wants Claude to wait on subagents across the board and accepts losing background commands and the **Ctrl+B** shortcut.